**Which calls cover the pages and documents that teams make with Claude?**

Marta is a backend engineer planning an internal tool that handles the pages, sites and documents her colleagues build with Claude. Before writing code, she wants to know which operations are available.

Anthropic's Compliance API calls these items Artifacts and groups four endpoints under `/v1/compliance/apps/code/artifacts`:

```
GET    /v1/compliance/apps/code/artifacts
GET    /v1/compliance/apps/code/artifacts/{artifact_id}/versions/{version_id}
GET    /v1/compliance/apps/code/artifacts/{artifact_id}/content
DELETE /v1/compliance/apps/code/artifacts/{artifact_id}
```

In that order, they are List Code Artifacts, Download Code Artifact Version Content, Download Code Artifact Content and Delete Code Artifact. Marta's tool can therefore list the Artifacts owned by organizations under the parent organization, fetch one particular version, fetch the current content, or permanently remove an Artifact with all of its versions. The deletion cannot be undone.